**Enterprise Frontier Safeguards isn't open to everyone at once, correct?**

Correct. Anthropic is rolling out Enterprise Frontier Safeguards (EFS) in phases, and the rollout is to eligible customers. Two limits follow from that wording. Availability is staged rather than arriving in a single release, and it is directed at customers who are eligible rather than at every account. EFS, which combines zero data retention (ZDR) with Anthropic's safeguards for detecting misuse, is therefore not something an organization should assume it already has. Anthropic points customers to their account team for more information.